A conference organizer preparing a talk on autonomous coding wants a real example of how someone tells an agent what "finished" looks like for a whole application. One example is the Canopy build plan, `prompts/canopy/BUILD_PLAN.md`, in Anthropic's GitHub repository anthropics/riv2025-long-horizon-coding-agent-demo. The repository was built for the AWS re:Invent 2025 demo and is now archived and no longer maintained. The plan specifies Canopy, a JIRA-like project management application with issues, sprints and Kanban boards, for an autonomous coding agent to build. Its definition of done is a block of success criteria in five categories: functionality, user experience, technical quality, visual design and build. Each category is a short list of requirements, some with numeric targets, such as search under 100ms or an initial page load under 2 seconds.